**Decision guide: follow, hold, or pin a version in Anthropic Terraform resources**

Claude Managed Agents resources in the Anthropic Terraform provider refer to versioned objects in several places, and leaving out `version` means something different in each. An agent gets a new version with every change, and an `anthropic_skill` gets one with every apply that changes a file (`latest_version_id` shows the newest).

| Where the reference appears | Behavior without `version` |
| --- | --- |
| An agent's `skills` argument | Uses the skill's latest version |
| `agent` on an `anthropic_beta_deployment` | Stays on its version when the agent gets a new one |
| A `predefined_agents` entry (the agents listed for subagent delegation or for workflows) | Takes the latest version at first apply, holds it, and takes the latest again if the entry's position changes |

**You want agent changes to roll forward.** Reference the `version` attribute. In a `predefined_agents` list, this entry is updated by any apply that changes the researcher:

```hcl
{ agent = { id = anthropic_beta_agent.researcher.id, version = anthropic_beta_agent.researcher.version } }
```

The deployment equivalent moves the deployment to the new agent version during the apply that changes the agent:

```hcl
agent = { agent = { id = anthropic_beta_agent.reporter.id, version = anthropic_beta_agent.reporter.version } }
```

**You want a delegate fixed on a known version.** Give the `predefined_agents` entry a literal `version`. An entry with only an `id` is a weaker hold, since adding or removing an entry above it moves it to the latest version.

**You want a skill to stay current.** List it in `skills` and omit `version`.

`anthropic_beta_deployment` is usable on Claude Models on Google Cloud (Anthropic managed), but it isn't among the resources for Claude Platform on AWS.